For Task 5 (Report Assembly), the initiating-coverage skill in Anthropic's anthropics/financial-services repository tells Claude to load detailed instructions from `references/task5-report-assembly.md` after verifying prerequisites. Claude is then directed to use its built-in DOCX skill to create and manipulate the Word document and its XLSX skill to read the Excel data from Tasks 2 and 3. The Read tool handles the markdown files from Tasks 1 and 3. The skill calls for actual file operations and says to use these skills, not Python libraries.